**Our org has CMEK turned on. I'm designing a pipeline on Claude Fable 5.2 around structured outputs. Any conflict?**

Yes, a direct one. Structured outputs are not available with Claude Fable 5.2 (`claude-fable-5-2`) in an organization that uses CMEK. The limit comes from the organization's setup, so a design that depends on structured outputs from this model won't work there and needs rethinking before you build.

Forcing a tool call isn't a way around it. On Claude Fable 5.2, a `tool_choice` of `any` or `tool` returns a 400, and prefill is unsupported too. Claude Mythos 5.2, open only to verified organizations, is the same model with the same API behavior as Claude Fable 5.2.